Usage tags (beta) in Claude Desktop on 3P are admin-defined cost labels, and they have two version thresholds. The feature as a whole needs Claude Desktop 18.57950.1 or later. Three parts need 19.28495.1 or later: tags on chats, sessions, and scheduled tasks; tags on Code sessions over SSH or in WSL; and the `header` field, which sends a tag's value to the model provider. Versions older than 19.28495.1 ignore both the `chatsAndSessions` and `header` fields.